An aquarium's developer has the web framework handing over the request as raw bytes plus a dictionary of headers. What remains is a small function that decides whether the feeding-log agent has jobs to pick up on the aquarium's server.

In Claude Managed Agents, a self-hosted sandbox worker executes tools on your infrastructure and can be woken by webhook. The Python SDK handler decodes the bytes, verifies them together with the headers, and branches on the event type:

```python
async def handle(raw: bytes, headers: dict[str, str]) -> dict:
    event = client.beta.webhooks.unwrap(raw.decode(), headers=headers)
    if event.data.type != "session.status_run_started":
        return {"status": "ignored"}
    asyncio.create_task(drain())  # keep a reference if your framework may GC it
    return {"status": "accepted"}
```

`client` is an `anthropic.AsyncAnthropic` instance, and `drain` is the coroutine that empties the work queue. Only `"session.status_run_started"` starts it. Every other event type gets `{"status": "ignored"}`. The drain is never awaited here, because a session run outlives the webhook delivery timeout.